**Leftover pictures from an earlier render**

A startup founder has gone through several drafts of a pitch deck with Claude in the same folder, and he wonders whether old preview pictures could get mixed in with the new ones. The pptx skill in Anthropic's anthropics/skills GitHub repository guards against this with one line placed just before the image rendering step:

```bash
rm -f slide-*.jpg
pdftoppm -jpeg -r 150 output.pdf slide
```

The `rm -f slide-*.jpg` command clears stale slide images left over from prior runs. It matches the same `slide-*.jpg` pattern that the skill later uses to list images for viewing. Because the deletion comes first, the listing afterward contains only what `pdftoppm`, the PDF-to-image tool, wrote in the current run, and Claude inspects the latest draft.